`/ip-legal:clearance`, a trademark skill in Anthropic's claude-for-legal repository, handles adjacent families (substitute word groups a competitor might adopt) differently depending on tools. With a trademark search tool connected, Claude is to re-run the search against each family the user confirmed, covering exact matches, phonetic matches and, where relevant, translation of foreign equivalents. Results go into the Similar Marks table with `Adjacent family` noted as their source. Without a connector, Claude is to say so and list the families as explicit next-step input for a full professional search.